The navigation menu on a furniture retailer's website opens only when the mouse pointer rests over it, and clicking the heading jumps to a different page. A quality assurance tester automating checks of that site wants to put the pointer there and press nothing.

In the beta Messages reference of the Claude API, the browser toolset's `hover` action covers this case. It moves the cursor to a coordinate or an element without clicking. The action's input type is `BetaBrowserHoverInput`, and the destination can be given either as a point in the browser viewport or as a reference to an element on the page.

This input sends the cursor to a point 240 pixels from the viewport's left edge and 60 pixels from its top edge, with no click:

```json
{
  "target": { "type": "coordinate", "x": 240, "y": 60 }
}
```